At a food delivery company, a developer polls a plugin record expecting "in progress" whenever the plugin is scanned again, but the earlier verdict keeps coming back. This is how `content_scan` works in the Claude Enterprise Plugins API. The field holds the scan result for the served version, the version members are given, as an object with `status`, `assessment`, and `reason`:

```json
{"status": "completed", "assessment": "pass", "reason": null}
```

The object describes a single scan. When a version has several, the API reports the newest completed one, if there is any, even while a later scan is `processing` or has ended as `errored`. A `completed` status therefore does not prove that no later scan exists. The field itself is `null` when the version was never scanned, so check for that before reading `status`.